# Questions about Auto, Manual and Plan modes in Claude Desktop on 3P

These answers apply to Claude Desktop on third-party (3P) used with an LLM gateway.

**I picked Auto and got `Couldn’t switch to Auto.` What happened?**
Claude Code is unable to run Auto mode for this task. One possible reason is a model that doesn't support it. `Auto isn’t available for this task. Switched to Manual.` has the same meaning. Select a model with Auto mode support first, and select **Auto** afterward. Depending on the install, the text may still use the labels `Automatically approve` and `Manually approve`.

**Why does my scheduled task fall back to Manual every time it runs?**
The task holds on to its stored mode. Each run on a model without Auto mode support therefore repeats the switch to **Manual**.

**My Code session failed in Auto mode, and changing it to Manual didn't help. Why?**
When the gateway or provider rejects requests for the provider's Auto mode review, a session whose turns have already failed continues to send the review's `anthropic-beta` value. A mode change inside that session may leave the failures in place.

**Is Plan mode a way around those failures?**
No. Code sessions in **Plan** mode request the review too while Auto mode is available, and Claude may enter **Plan** mode without being asked.

**What does `Auto mode needs a newer version of Claude Code` want from me?**
Your Claude Desktop version is still reaching for the built-in safety check, which has ended. Get Claude Desktop 19.9903.1 or later. Until it's installed, work in **Manual** mode and don't ask Claude to use a browser or the preview pane.